Starting a conversation over is unnecessary when the only problem is stale tool output. A Claude Platform agent deep into a long loop may be carrying `tool_result` blocks that mattered when they arrived and have no use now. Those old blocks can be removed from the conversation history while the conversation carries on, and the feature that removes them is context editing.